The environment key of a self-hosted sandbox in Claude Managed Agents (beta) authorizes posting custom tool results. Those results are the `user.custom_tool_result` events that answer an agent's calls to tools your code runs. Since the environment key covers this, the worker host doesn't need your Claude API key. Workers on Claude Models on Google Cloud (Anthropic managed) are the exception: they use Google Cloud credentials in place of the environment key.